**The `anthropic:unknown` prefix is not a tag value**

`anthropic:unknown` at the start of a value means the value is not one of the tag's own. It can show up in a Usage and Cost Analytics API report grouped by `tags.claude_apps`, which covers projects, chats and sessions and is in beta for eligible Claude Enterprise organizations. Planning for such reports also means taking in the considerations for a report by project tag, since those apply here as well.